Knitters share patterns on a crafts site whose C# backend passes each PDF to Claude as a raw stream. It compiles, but the developer sees no place in that code to say what the file is called or that it is a PDF.

In the Files API of the Anthropic C# SDK, the `File` property of `FileUploadParams` takes a `BinaryContent`. That type implicit-converts from a `Stream` or a `byte[]`, which explains why the bare stream was accepted. Setting the file name and content type means building the object yourself:

```csharp
FileMetadata meta = await client.Files.Upload(new FileUploadParams
{
    File = new BinaryContent
    {
        Stream = File.OpenRead("cable-scarf.pdf"),
        FileName = "cable-scarf.pdf",
        ContentType = new("application/pdf"),
    },
});
```

`FileName` holds the name, and `ContentType` is constructed from the type string. `client.Files` needs SDK 12.41.0 or later and no beta header, since the Files API is out of beta.